Reduced session persistence and more frequent re-initialization are two effects that Model Context Protocol (MCP) servers using Server-Sent Events (SSE) may experience over time with Claude.ai. Such servers are still said to continue working; the warning is about possible reduced functionality, with these two effects listed as part of it. This is the position of `drafts/announcement-sse-deprecation.md`, a deprecation announcement in the anthropics/claude-ai-mcp GitHub repository that is marked as a draft needing comms review.